An infrastructure engineer, Tomás, runs a Model Context Protocol (MCP) server whose data-analysis requests take many minutes. He would like the server to let go of the connection while the work continues, and he wonders whether the protocol permits it.

SEP-1699, created on 2025-10-22, says it does, under one condition. With the Streamable HTTP transport, a server MAY disconnect at will at any point after it has sent an event ID to the client on the server-sent events (SSE) stream. This lets the server avoid long-running connections. Tomás makes sure the event ID goes out first, which the stream's opening event with an `id` and empty `data` accomplishes, and only then closes the connection when it suits him. Since SEP-1699 is preserved as a historical record, he checks the current MCP specification for authoritative wording.